The `k12-lesson-plan-creation` skill in anthropics/k12-teacher-skills places handwriting lines only under full-sentence answers. In K–5 they appear by default. From grade 6 up they appear only where the teacher asks for them or where `lesson.json`, the file holding the lesson's content, marks the answer box with this setting:

```
ruled: true
```

Students do math work in open space, but a math task whose answer is a written response follows the regular handwriting-line rules. All lines must be the same distance apart.